An engineer building a lecture-capture tool for a university wants to allocate memory for incoming meeting video, and he has to know how many bytes one frame occupies.

Raw video from the Zoom Meeting SDK on Windows arrives in YUV420 (I420) planar format, according to the Windows reference in the Zoom plugin of Anthropic's knowledge-work-plugins repository. Planar means that the frame is held as three separate blocks, called Y, U and V. The Y plane takes `width * height` bytes. The U plane and the V plane each take `(width/2) * (height/2)` bytes, a quarter of the Y plane apiece. Together they come to `width * height * 1.5` bytes.

For a 1280x720 stream, his arithmetic gives 921,600 bytes for Y, 230,400 for U and 230,400 for V, which totals 1,382,400 bytes per frame.